**Q: My Claude Opus 4.6 requests pin `temperature` and cap reasoning with a token budget. How do I set the budget on Claude Fable 5.2?**

You don't set one. Manual extended thinking, the form below, returns a 400 error on Claude Fable 5.2:

```text
thinking: {type: "enabled", budget_tokens: N}
```

Remove it and choose an effort level. Adaptive thinking is always on for Claude Fable 5.2: the model determines when and how much to think, and the `effort` parameter governs how deeply. Five levels are supported, with `high` as the default.

The `temperature` setting goes too. Code coming from Claude Opus 4.6 or any earlier Opus model must take `temperature`, `top_p` and `top_k` out of its Messages API requests. Since thinking and response text share `max_tokens`, review that limit as well.